# Decision guide: Microsoft 365 tokens and sign-in in Claude Desktop

Claude Desktop v1.49585.0 (2026-09-08) gave administrators two new choices for Microsoft 365.

## Choice 1: which tokens the connector requests

The built-in Microsoft 365 entry in `managedMcpServers` began accepting `continuousAccessEvaluation`:

```json
{
  "server": "microsoft365",
  "continuousAccessEvaluation": "disabled"
}
```

- **Keep `enabled` (the default)** if you want tokens that react quickly to administrative action. The bundled connector asks for Microsoft Graph tokens capable of Continuous Access Evaluation. They last up to about 28 hours, yet they stop working within minutes once an administrator revokes sessions or disables the account. In tenants that enforce a location or compliant-network Conditional Access policy, use from outside that network also cuts a token off.
- **Pick `disabled`** to stay with standard one-hour tokens.

Either way, a change affects only tokens issued after the connector next starts.

## Choice 2: whether sign-in may fall back to the browser

`microsoftAuthBroker` gained the value `required`. The broker is the operating system's sign-in component: WAM on Windows, the Company Portal SSO extension on macOS.

- **Choose `required`** when the refresh token should stay with the broker. If the broker is unavailable, sign-in fails and the browser is not used. The connector also deletes the token cache that a previous browser sign-in left on disk.
- **Avoid it on Linux.** No broker exists there, so the value is unsupported.
- **Wait if the fleet is mixed.** Releases before v1.49585.0 interpret `required` as `disabled`, which means browser-only sign-in. Deploy it after every device has reached v1.49585.0 or later.